A greenhouse-control agent checks humidity through a custom `read_sensor` tool and, in the same turn, asks a stronger model how to rebalance the watering schedule. The developer waits for a pause signal that never arrives.

The agent uses the advisor tool (`advisor_20260301`, in beta on the Messages API with the header `advisor-tool-2026-03-01`), which lets the working executor model consult an advisor model server-side. When the executor calls the advisor and a client tool together, the response ends with `stop_reason: "tool_use"`, not `"pause_turn"`.

The fix is to handle it as an ordinary tool turn: read the sensor and send back the `tool_result` block. The advisor call is still pending at that point, and it runs at the start of that next request. `pause_turn` applies only when no client tool call in the turn is awaiting a result.